Claude can stop asking some users for approval the moment an admin lifts the limit on a Microsoft 365 connector tool, because a user's earlier Always allow choice can take effect right away. Other users keep being asked by default until they pick Always allow themselves. This concerns the 11 email-sending, calendar, automatic-reply, and Teams messaging tools limited on Team and Enterprise plans, outside organizations that have enabled HIPAA. Admins who see a notice about them end the limit tool by tool, by selecting Always allow on the Tools tab, in Review tool restrictions, or in Review write tools.